**Giving every new session its first input**

When a session is created from a deployment in the Claude API's beta Managed Agents, it receives a preset list of events right away. That list can contain user messages (`user.message`), outcome definitions (`user.define_outcome`) and appended system context (`system.message`). It cannot be empty, and it tops out at 50 entries. The list is supplied as the `initial_events` array in the body of the Create Deployment request, `POST /v1/deployments`.